**Sign out everywhere**

**Sign out everywhere** is an action in the menu on a member's row at claude.ai under **Organization settings > Members**. Selecting it ends all of that member's sign-ins to the Claude organization. Those include the Claude Code sign-ins on remote machines, which Claude Desktop can make for SSH sessions when the person uses a Claude account. The action doesn't remove anyone: the person stays a member of the organization.